**Q: What query checks whether my TRES Finance report exists and whether it's finished?**

The tres-report-create skill in the TRES Finance plugin for Claude Code uses the `report` query, filtered by the exact `exportName` that triggered the export. Polling looks like this:

```graphql
query($name: String, $ordering: String, $limit: Int) {
  report(name: $name, ordering: $ordering, limit: $limit) {
    results { id name status link reportSize exportFormat createdAt }
  }
}
```

```json
{ "name": "<the exportName from Step 1>", "ordering": "-created_at", "limit": 1 }
```

Step 1 is the trigger step. The verification check that runs right after the trigger uses the same query and the same variables, with `ordering` set to `"-created_at"` and `limit` set to 1, but it selects only `results { id name status }`, because its job is just to confirm that a row was created.